The team behind an internal code-review bot stores safeguards data in its own bucket. One engineer tightened several IAM roles yesterday, saw a passing check this morning, and concluded that nothing broke.

That conclusion goes too far. For customer-owned storage with Enterprise Frontier Safeguards (EFS, in beta), Anthropic runs checks at two points. One happens before a workspace first uses a bucket. The other runs once a day, on every bucket that a workspace uses and on every bucket shown as **Draining** (used by a workspace before, but not now).

The daily check doesn't prove that all access works. It can pass while the bucket's IAM roles for Transcripts and Safety Cases are failing. The engineer should review what yesterday's change did to those roles directly. He should also keep in mind that, with a daily schedule, the displayed result can predate a more recent edit.